# Advice column: "My Claude Fable 5.2 bot ponders before saying hello"

**The letter.** Our internal helpdesk bot calls Claude Fable 5.2 on the Claude API, and we never set an effort level. When someone types "good morning," the reply is slow to begin. We told it to answer directly without deliberating and saw no change. Its answers also run longer than we like. Is one setting behind both problems?

**The reply.** You have two separate problems with two separate fixes.

The slow start comes from effort, the setting that governs how much Claude Fable 5.2 thinks, how many tool calls it makes, how long a turn lasts, and how many tokens it spends. The levels are `low`, `medium`, `high`, `xhigh`, and `max`. Because you set nothing, you are running `high`, the Claude API default for this model. At `high` and above, Claude Fable 5.2 thinks ahead of nearly every reply, greetings included. Your instruction failed as expected: in Anthropic's testing, asking for direct answers without deliberation didn't stop thinking at `medium` and above. Run those simple turns at a lower effort instead.

If the level has to move inside a live conversation, prefer per-message effort, a beta feature enabled with the `mid-conversation-output-config-2026-07-01` header, because it preserves the prompt cache. On a platform that lacks it, send a different top-level `effort` value on the next request and accept that the cached messages can be invalidated.

The long answers won't shrink much from that change. Effort has little influence on how long Claude Fable 5.2's responses are. Describe the length and tone you want in the prompt, and tune the prompt and the effort level side by side.